**Q: My habit is to plan delegated work as a numbered list of steps. Is that the right way to choose tasks for Claude Tag? And does the channel matter?**

Start from the outcome instead of the steps. Imagine handing the job to someone who understands your workspace completely, and ask what you would want that person to pull together or figure out. That result is the work to give Claude Tag.

The channel does matter, because it determines who can see the work. Before posting, check whether the channel you chose is an appropriate place for the task. Sensitive work belongs in a private channel.